Long ago, someone working on a warehouse label-printing service reached into the Anthropic library's internals to borrow type names for its networking settings. The service asks Claude to shorten product names, and it is now moving from 0.x to 1.x of the `anthropic` Python SDK.

Imports from the private module `anthropic._types` need checking in this upgrade. Two names from that module, `AsyncTransport` and `ProxiesDict`, are among the exports that 1.x renamed or removed. A line like this one goes on the checklist:

```python
from anthropic._types import AsyncTransport, ProxiesDict
```

The developer finds such lines with a literal search:

```bash
rg -n -F -e "AsyncTransport" -e "ProxiesDict"
```

A match counts when the name is imported from `anthropic._types`. The same name coming from somewhere else is an unrelated use and is left as it is.